"Retrieval Augmented Generation", abbreviated RAG, is a module of the Claude Academy course "Claude with Google Cloud's Vertex AI". It starts with text chunking strategies and text embeddings, then presents the full RAG flow and a lesson on implementing it. Later lessons cover BM25 lexical search, a multi-index RAG pipeline, reranking results and contextual retrieval. A quiz concludes the module.